**Q: Does Claude Desktop's single sign-on for an LLM gateway always have to go through the browser, or can it use the operating system's sign-in?**

The browser isn't the only route. The configuration key `inferenceGatewayOidcAuthFlow` can run the gateway sign-in through the OS identity broker in place of the browser. Single sign-on itself is still turned on by setting `inferenceCredentialKind` to `interactive` and supplying `inferenceGatewayOidc`.

Two cautions apply. Read Claude Desktop's broker guide before you register the application with your identity provider. Also, Microsoft Entra tenants in GCC High or DoD sign in through the system browser and not through the OS identity broker.